**Q: New to Claude for Government here. How do I log out my other devices without logging myself out? I'm guessing it asks "are you sure" first?**

It doesn't ask. There is no confirmation prompt, and the session is revoked as soon as you select the button, so check the row first. Go to the **Sessions** tab in the web portal, which lists your active sign-ins. To end one, select **Sign out** on its row. To end everything except the one you are using, select **Sign out *N* other sessions** below the list, where *N* is the number of other sessions. Neither action affects the session you are currently using.